Someone reading a remote session transcript through Anthropic's Compliance API may want to know when permission for a tool call was sought, what the answer was, or whether a request concerned a call on the user's own computer. Those events appear in the response of GET `/v1/compliance/apps/sessions/remote/{claude_remote_session_id}/messages` as content blocks whose `type` is `"control"`, known as Control blocks. They identify the event and state any decision. The arguments a tool received and the output it returned are not carried in them.